Marguerite runs the tooling for a newsroom's research agent. She knows the agent has around sixty versions, yet her script prints only twenty of them and stops.

Twenty is the default page size of List Agent Versions, the beta Managed Agents endpoint of the Claude API at `GET /v1/agents/{agent_id}/versions`. The optional `limit` query parameter, an int32 number, sets the maximum results per page. It defaults to 20 and cannot exceed 100. Asking for 100 lets all sixty fit within one page's maximum:

```bash
curl "https://api.anthropic.com/v1/agents/$AGENT_ID/versions?limit=100" \
    -H 'anthropic-version: 2026-10-21' \
    -H 'anthropic-beta: managed-agents-2026-04-01' \
    -H "Authorization: Bearer $ANTHROPIC_API_KEY"
```

Once the agent passes 100 versions, `limit` alone will not be enough. Marguerite's script then has to take the `next_page` cursor from each response and send it as the `page` query parameter until `next_page` is null.